Owning 50% or more of an entity's outstanding shares is one of three alternative tests for grouping legal entities into one Contributor on Anthropic's claude-code-playground project. Beneficial ownership of the entity is another. The remaining test is having the direct or indirect power, by contract or by other means, to cause the entity's direction or management. Meeting any one of them amounts to "control" as version 2.2 of the project's Individual Contributor License Agreement defines it.